# Troubleshooting: Office stops responding during a Claude for M365 request

**Symptom: Office is unresponsive and Claude is waiting on a step.**
Wait. Do not click repeatedly.

**Symptom: Claude reports a timeout.**
Office may still be running the step even though Claude stopped waiting for it. Hold off until Office responds, save the file, and then request a smaller step.

**Symptom: the Office app closes.**
Reopen the file and look for the Document Recovery pane. Excel offers a second route: File, Info, Manage Document, Recover Unsaved Workbooks. Start a new chat and make the request smaller.

**Symptom: it happens often.**
Bring in your IT admin. In the Claude pane, select More options, then Download Transcript. Send the downloaded file and the time of the problem through your usual support channel. The file contains your chat.

**What the admin does next.**
The investigation begins with the time you report and your transcript, which shows what Claude was doing. The remaining records are checked in this order:

1. Windows records: Reliability Monitor, Event Viewer (event 1000 marks a crash and event 1002 marks a hang), and Windows Error Reporting files.
2. The Office Telemetry Log, which holds add-in CPU and error events and stays off until an admin enables it.
3. The organization's OpenTelemetry collector, which has a trace for every user turn.

The Windows and Office records in items 1 and 2 exist on Windows only.